**Learning about MCP server changes without asking each time**

A client that connects an AI application to a server needs to stay in sync when something on that server changes, such as its list of tools. Polling, meaning repeatedly asking the server for the current state, is one way to do so. The Model Context Protocol (MCP) adds a second way: the server itself tells the client that a change happened. Because such messages are not guaranteed to arrive, clients should keep polling as well. MCP calls these server-sent messages real-time notifications.